Anyone who has a customer's Claude API key can make requests that are billed to that customer, so the key behaves like a password and a third-party platform that receives one has to protect it. Sharing a key has been the usual way to pay for Claude API usage on such platforms. Anthropic offers what it calls a more secure alternative in linked billing, a beta feature of the Claude Platform.